**Q: In one of my Claude Code cloud sessions, `/plan` refuses to launch and mentions a session "only your account can send to." How do I get it running?**

Start a fresh session and run the command there. The full error that a Claude Code cloud session shows is:

```
/plan didn't start. Type it yourself in a session that only your account can send to
```

Go to https://claude.ai/code, start a new session, and type `/plan` in it yourself. Both parts matter: the session should be a new one, and you are the one who types the command. This remedy applies when the message appears in a cloud session.